Porting a Claude Managed Agents (beta) agent definition between SDKs means adjusting spellings. The list of MCP servers, `mcp_servers`, becomes `MCPServers` in Go, `McpServers` in C#, and `mcpServers` in both PHP and Java. The system prompt, `system`, gains a trailing underscore in Ruby as `system_` and is `System` in Go and C#. Those last two languages also capitalize the remaining fields, giving `Name`, `Model`, `Tools`, `Skills`, `Multiagent`, `Description` and `Metadata`.